An IT administrator at a retail chain writes Java utilities to manage her company's Anthropic organization. She wants to step through rate limit lists page by page and see usage broken down by user, and she needs to know which SDK version supports each job.

The Anthropic Java SDK added these pieces over three releases:

- 2.58.0 (2026-08-26) added support for Organization API endpoints.
- 2.60.0 (2026-09-01) added organization compliance settings in the Admin API and pagination on the organization rate limit list endpoints.
- 2.61.0 (2026-09-04) added Claude Tag category and user breakdowns to usage reports.

Her rate limit utility needs 2.60.0 for pagination. Her usage utility needs 2.61.0 for the Claude Tag category and user breakdowns, so standardizing on 2.61.0 or later covers all of them.